**Q: Our business teams send NDA requests all the time. I'm assuming the `/legal-response` skill asks whether the NDA is mutual or one-way before it drafts anything. Correct?**

Yes. Whether the NDA is mutual or unilateral is one of the details that the `/legal-response` skill in Anthropic's Legal Productivity Plugin tells Claude to gather for an NDA request. The full list has five entries: the requesting business team and contact, the counterparty name, the purpose of the NDA, mutual or unilateral, and any special requirements. Claude prompts you for these in Step 4 of the workflow, after the escalation check and before it populates the template. The inquiry type is `nda` or `nda-request`:

```
/legal-response nda
```